Disputed patent terms and baseline civil elements get flagged, and charting proceeds under stated assumptions, when Claude works on a claim chart or element chart in Anthropic's claude-for-legal repository. The approach follows from a limit that the `litigation-legal` plugin's `/claim-chart` skill sets for itself: deciding claim construction (patent mode) or the controlling elements (civil mode) is outside what the skill does.